# Design note: where an MCP extension's stage is recorded

SEP-3392 (Extension Lifecycle, created 2026-09-25) had to decide where the Model Context Protocol shows that an extension is Experimental, Beta or Stable. It weighed the repository name, the extension identifier and the specification directory.

**Repository name, rejected.** An earlier draft used `experimental-ext-<name>`, `beta-ext-<name>` and `ext-<name>`. That limits a repository to one stage, yet a single area often has work at several. Renames also break package names and module paths at every stage change, even though GitHub redirects them.

**Identifier, rejected.** A form like `io.modelcontextprotocol.experimental/<name>` would expose the stage on the wire, but implementers would have to edit code and identifiers at each transition. A `revision` string in the extension's settings object gives most of the benefit at less cost. The SEP likewise dropped the SEP-2133 rule of a new identifier for every Stable breaking change, and keys behavior to the negotiated protocol revision.

**Directory, chosen.** The stage appears in every link to the specification, and one repository can serve all stages. Two costs come with it. Moved paths are not redirected, so default-branch links to an old path fail, while tag and commit links survive and the extensions page on the MCP website remains the stable entry point. A move also needs only write access, where a rename needs administrator access, so a Core Maintainer must approve each move that Extension Maintainers make.

**What stands behind the directory.** Entering Beta takes a SEP, because Beta is the first stage at which the project lends its name to an extension. Changes inside Beta need no SEP, since Core Maintainer review of each one would tie extensions to a process that takes months.